**`thread_not_found`: added tools and unfinished server work**

`thread_not_found`, a 404 error on Claude Messages API message threads, is expected in two cases that affect both running results (the async call is still running) and late results (sent for an earlier call). The first is a result for a tool that a `tool_addition` block defined, through mid-conversation tool changes, which are in beta. The second is a result sent after a response with an unfinished server tool call, MCP connector call, or run of Claude's code.